**What Claude Connectors are and how to add one**

Claude Connectors are pre-built integrations that give Claude instant access to tools, databases, and applications. Adding one takes three steps: open Claude, browse the available connectors, and click to add the chosen one. In its October 31, 2025 article on the Model Context Protocol (MCP), the open standard behind Connectors, Anthropic recommends browsing for a Claude Connector as the way to start trying MCP.